**I keep Xcode 26 and Xcode 27 side by side. How do I make Claude Code Desktop's simulator pane use the older one?**

The iOS Simulator pane in Claude Code Desktop (public beta on macOS), which streams your app from Apple's iOS Simulator, uses whichever install `xcode-select` points at. To change it, select the install you want by its path. If that Xcode lives at `/Applications/Xcode-26.4.app`, run this in Terminal:

```bash
sudo xcode-select -s /Applications/Xcode-26.4.app
```

Substitute your own path if the app is named differently. One step remains afterward: quit and reopen Claude Desktop so that the pane uses the newly selected Xcode.